**When Anthropic always reviews before marking a listing**

If a Claude connector's server metadata leaves out the Identity Assertion JWT Authorization Grant (ID-JAG) grant profile, Anthropic reviews the developer's declaration every time before marking the directory listing. With the profile listed, a review is still possible but not certain. The declaration in question is the one made through **Declare support** on the **Auto-connect** card of the developer portal. It covers Enterprise Managed Auth, which is offered on Claude Team and Enterprise plans and marked on Verified listings only.